**Applications suited to prompt caching**

Prompt caching, the feature that lets Claude reuse computational work from previous requests, fits several common kinds of application: chatbots, document analysis tools, and any system that maintains conversation context. Each of these makes multiple requests with overlapping content within a short timeframe. That pattern lets follow-up requests read from the cache, which makes them cheaper and faster for teams using Claude with Amazon Bedrock.